A working tunnel is not proof of access. An MCP tunnel that a Claude Enterprise organization created in claude.ai during the research preview goes on working, yet research preview access isn't transferred to MCP tunnels. To learn where the organization stands before migrating, look at the tunnel's page for one of two markers, the **Beta** badge or a **Beta token**. Either marker confirms access. When both are absent, the Anthropic account team handles the request for access to MCP tunnels.